**Claude in Slack paused on my request and told me to wait a bit. Should I get our admin to raise the budget?**

Not for that message. Claude Tag has two different limits that can stop work, and the reply tells you which one you met.

When work would cross a spend limit, Claude Tag declines it and tells the requester in the thread. The fix there is to ask an Owner of your Claude organization to raise the limit or add to the usage balance.

A separate throughput limit can also pause work. In that case the reply names a short wait, as yours did, and raising the spend limit doesn't clear it.